**Q: I figured the Superhuman Mail plugin's examples stop at reading and drafting, with nothing about sending mail from Claude. True?**

No. The Superhuman Mail listing in the Claude marketplace includes sending among its example uses. Under "Send emails from Claude" it shows the request "forward the last invoice to finance@acme.co and say it’s approved", which forwards a message with a note attached.

Two more examples go beyond drafting as well. Checking read statuses is illustrated with "who hasn’t opened the exec dinner invite yet?", a question about which recipients have not opened a message. Managing multiple accounts is illustrated with "add maya@acme.xyz to Superhuman Mail", which adds another email account.